Services in a hotel chain's guest-messaging system were written at different times, so one pins `claude-opus-4-5-20251101` and another calls `claude-opus-4-7`. The home-made throttle keeps one counter per model string. Claude Platform's Rate Limits API shows why that design overestimates capacity: model limits are grouped, and several versions share a single set.

In an example response from `/v1/organizations/rate_limits`, the `model_group` entry labeled "Claude Opus 4.x" has this `models` list:

```json
[
  "claude-opus-4-5",
  "claude-opus-4-5-20251101",
  "claude-opus-4-6",
  "claude-opus-4-7",
  "claude-opus-4-8"
]
```

All five strings count against the same `requests_per_minute`, `input_tokens_per_minute` and `output_tokens_per_minute` limits. The throttle should keep one counter set per group, keyed on `group.id`, which never changes. It should also reread `models` on a schedule, since that list changes when Anthropic moves a model between groups.